# Which Import Route Is Open to You in Claude Desktop on 3P?

Once an administrator has turned it on, the import wizard in Claude Desktop on third-party (3P) offers two ways to bring in claude.ai chats and projects, signing in to claude.ai or choosing a downloaded export file, plus a step for tasks and Code sessions already on the computer. Two questions decide which of these you can use.

**First, what kind of claude.ai account holds the history?**

- *Personal account:* it can always export.
- *Team or Enterprise workspace:* a workspace owner must have enabled member data export, which is off by default.
- *HIPAA-ready organization:* member data export can't be turned on. Signing in and choosing a file both depend on it, so neither works. Local tasks and Code sessions may still be importable.
- *Organization with customer-managed encryption keys:* **Sign in to claude.ai** is unavailable. Some of these organizations can still export from claude.ai, which leaves the downloaded file as a possible route.

**Second, has the administrator set `allowedOrganizationUuids` under `claudeAiImport`?**

This managed configuration key lists the claude.ai organizations users may import from. When it is set, signing in to a listed organization is the only way to import. A sign-in to another organization or to a personal account is refused, and the options to import from a file or from earlier sessions on the computer are turned off.

**Putting the answers together:**

| Account | Key not set | Key set |
|---|---|---|
| Personal | Can export and import | Sign-in refused |
| HIPAA-ready organization | Local tasks and Code sessions only | Local option also off |
| Customer-managed keys | File, if the organization can export | File option off |